**Q: Our users launch Claude Desktop on 3P from the Dock, not from a terminal. Will my credential helper fail to find `aws` or `gcloud` unless I hard-code their locations?**

You can call them by name. Claude Desktop on 3P runs the credential helper, the executable that prints the inference token, with a `PATH` that includes the user's login-shell `PATH` and standard install locations in addition to the app's launch environment. A script can therefore invoke tools such as `aws` or `gcloud` by name even when the app was started from the Dock or Finder.

Files are a different matter. Use the full path of each file that the helper reads or writes, because a relative path resolves against the helper's working directory.